A freight-tracking service in Rust must turn carriers' free-text status notes into records whose shape was agreed with a partner as JSON. No Rust type describes that shape, and the engineer would like to send it as written.

Structured outputs on the Claude API make Claude's response follow a JSON schema, and the schema may be raw JSON. In the Claude Rust SDK, write it with the `json!` macro from `serde_json`, wrap it in `JsonOutputFormat::new()`, and attach it to `MessageCreateParams::builder()` through `.output_config()`:

```rust
let format = JsonOutputFormat::new(json!({
    "type": "object",
    "properties": { "status": { "type": "string" } },
    "required": ["status"],
    "additionalProperties": false,
}));

let params = MessageCreateParams::builder()
    .model(Model::ClaudeOpus5_6)
    .max_tokens(1024)
    .messages([MessageParam::user(note)])
    .output_config(OutputConfig::new().format(format))
    .build();
```

`note` is the carrier's text, and the model is Claude Opus 5.6. `OutputConfig::new().format(format)` is the layer between the format and the request builder.